**Fully expired, unreadable or nonexistent: one status code**

A session whose calls have all passed retention gets the same status from the Compliance API as a session that never existed. The same holds when the session sits in an organization outside the key's reach, or when zero data retention applies to it. In each of these four cases, the Claude Enterprise endpoint for transcripts of local sessions (those run on a user's machine), `GET /v1/compliance/apps/sessions/local/{session_id}/messages`, responds with 404 Not Found. Sending an ID with an invalid format leads to a different result: 400 Bad Request.